**Q: A CI run just went red and I haven't dug in yet. What does Anthropic suggest as a first step before I sink hours into it?**

Start with Claude.ai, the web interface. Anthropic's October 2025 article "Fix software bugs faster with Claude" recommends a first-pass analysis there, pasting stack traces and describing symptoms to analyze error patterns and generate investigation hypotheses before committing to time-intensive debugging. Example questions from the article include:

- "Here's a test failure from CI. What could be causing it?"
- "Why might this Redux selector return undefined sometimes?"

Anthropic says such questions help validate theories quickly, expose blind spots and prioritize which debugging approaches to try first.